**We have a working `computer_20251124` integration on Claude Opus 4.6. How far can we upgrade the model without touching the tool?**

Any model listed for that beta version works unchanged, with the `computer-use-2025-11-24` header. By family:

- Opus: Claude Opus 5, 4.8, 4.7, 4.6, and 4.5 (4.5 is deprecated on Anthropic-operated platforms)
- Sonnet: Claude Sonnet 5 and 4.6
- Fable: Claude Fable 5.1 and 5
- Mythos: Claude Mythos 5.1 and 5

Amazon Bedrock extends the list with Claude Fable 5.2, Claude Mythos 5.2, Claude Opus 5.5, Claude Sonnet 5.5, and Claude Haiku 5.5. That extension is specific to Bedrock: Claude Opus 5.5 on the Claude API accepts only `computer_toolset_20260801` and returns a 400 error for earlier versions.